An onboarding script for Claude Enterprise might invite new people and place them in groups as part of the invite, or invite them with the `managed` role. The member-writing scope alone isn't enough for either action, nor for moving an existing member to `managed` through a role change. All three cases call for an Enterprise Admin API key that holds `write:members` together with `write:rbac_groups`.